**My plan for testing customer IDs on Vertex AI: send a Claude request with each one, and treat any error as a bad ID. Will that catch typos?**

Don't rely on it. On Vertex AI, and equally on Amazon Bedrock, a request carrying a user profile ID can succeed without that success confirming the ID matches an existing profile. A user profile is the registration of one end customer, identified by a `uprof_` ID, so a test based on successful responses tells you nothing certain about attribution. Take the ID directly from the `POST /v1/user_profiles` response and store it on your customer record, as that call isn't idempotent. Also confirm that your Google Cloud project (or AWS account, for Bedrock) is linked to the profiles' organization.